A bid ruling in the claude-for-manufacturing plugin has to show who made it, when, and what they were looking at. Once an inquiry's `bid_decision_state` leaves `draft`, the intake form must name the estimator in `bid_decision_by`, give the time in `bid_decision_at`, and preserve in `bid_decision_basis` the inquiry-level and per-line recommendation as it then stood. If re-scoring later alters the recommendation and the confirmation lapses, the change and its timing are written to `bid_decision_reset`.